Lena, an Owner of a Claude Team organization at a design agency, linked exactly one GitHub organization herself. She then learns that a developer's personal GitHub account is linked as well, and she wonders how it got there.

By default there are two routes, and she used only the first. In an Owner connection, an Owner or Claude Ship admin opens the Git providers page (claude.ai/admin-settings/source-control), clicks **Connect** or **Add organization** in the GitHub section, and installs the Claude GitHub App on an organization they own.

The second route is a member connection. When a member signs in with GitHub, Claude can link accounts which that member owns and which already have the app installed. A personal account counts. Her developer had the app on his own account, so signing in with GitHub was enough. Both routes can be restricted with **Only allowed accounts can be linked**.